**Token looks fine, request is identical, but server tools ran first. Why won't a clean resend redeem it?**

*`fallback_has_prefill_claim` is `true` on the refusal.*

That combination narrows your options. In the fallback credit beta on the Claude Messages API (`fallback-credit-2026-07-01`), once server tools have run and `fallback_has_prefill_claim` is `true`, the token works only on a retry that continues the partial response. Append the refused content as one assistant message, without tool calls that have no result, and trim trailing whitespace. In Python:

```python
blocks = [b for b in response.content if b.type != "tool_use"]
if blocks and blocks[-1].type == "text":
    blocks[-1] = blocks[-1].model_copy(update={"text": blocks[-1].text.rstrip()})
messages = [*messages, {"role": "assistant", "content": blocks}]
```

Send these `messages` with the token. The fallback model picks up from there, and the server tools that already ran don't run again.